**I've always assumed mutect2 was the germline caller and haplotypecaller the somatic one in sarek. Is that how the Nextflow skill sets it up? And what read lengths can I give for my ATAC-seq data?**

You have the two reversed. For the nf-core sarek pipeline, which does variant calling, the nextflow-development skill in Anthropic's bio-research plugin names haplotypecaller as the tool for germline calling and mutect2 as the tool for somatic calling. For the atacseq pipeline, which measures chromatin accessibility, the skill offers four values for `read_length`: 50, 75, 100 or 150. Both the sarek tools and the atacseq read length are options that the skill has Claude confirm with you before running the pipeline.